Participant and WG Member are two participation levels in Model Context Protocol (MCP) groups, and they are reached in different ways. A Participant is an active contributor to group discussions, and being listed as one takes a request to one of the group's Leads. A WG Member is a sustained contributor with demonstrated expertise, and that status follows a separate nomination process.